`model_context_window_exceeded` is a stop reason, a value that reports why a response ended. The Anthropic Go SDK (`anthropic-sdk-go`) added it in version 1.60.0, released on 2026-07-23. It was the only feature listed for that release, which fell between 1.59.0 on 2026-07-22 and 1.61.0 on 2026-07-24.